For reasoning after each tool result on Claude Models on Google Cloud (Anthropic managed), a developer may use Managed Agents or the Messages API. Both accept Claude Mythos 5, 5.1 and 5.2 and Claude Fable 5, 5.1 and 5.2. They also accept Claude Haiku 5.5, Claude Sonnet 4.6, 5, 5.5 and 5.6, and Claude Opus 4.6, 4.7, 4.8, 5, 5.5 and 5.6. A beta in the Messages API, paired with deprecated extended thinking, covers Claude Haiku 4.5 and Claude Opus 4.5. These lists describe support for interleaved thinking.